A product manager at a meal-delivery company spends much of her day in conversations with Claude. She keeps leaving them to check which tests are running on the checkout page and which features are switched on. She would rather ask those questions where she is already working.

Her team runs its tests and switches in Statsig, so the Statsig plugin on the Claude marketplace fits. It is a connector that links Claude to a Statsig project. Its listing describes the purpose in one line: "Explore experiments, inspect feature flags, and manage Statsig project configuration from Claude."

To set it up, she opens the Statsig listing on the Claude marketplace and chooses "Add to Claude". She then signs in to Statsig and selects the project and access level she wants to authorize.